How can an agent get better every day? One answer is to handle its instructions the way a software team handles code: someone edits them, the edit is reviewed, and it is merged like any other pull request (PR). An agent that improves itself daily through this practice is described on the claude.com page for a Code with Claude session about teaching agents to learn from your team.